**Reply to a colleague: moving our extraction job to a different Claude model**

Hi Priya,

You asked which model the product-listing extraction job should use now that newer ones are available. Here is how I would approach it.

The newest models Anthropic measured, from lowest to highest in cost and capability, are Claude Haiku 5.5, Claude Sonnet 5.5, Claude Opus 5.5 and Claude Fable 5.2, the frontier model. Our job runs at high volume and we validate each output against a schema, which is the case where Claude Haiku 5.5 should get the first trial.

Your spreadsheet ranks the candidates by price per token. Please rank them by cost per completed task. A newer version is not automatically cheaper either. Most upgrades did cost less per solved task in Anthropic's coding tests, but one can also raise it, so run our own listings through it before we switch.

One pricing rule could distort the Haiku trial. On the Messages API, a Claude Haiku 5.5 request whose prompt exceeds 100,000 tokens is charged 5 times as much for every token, including the output. Cached content does not escape the count, since both cache reads and cache writes add toward the 100,000. Our worker appends each listing to one long conversation, so compact it between tasks, before the prompt reaches that size.

Finally, treat any percentage or multiplier from Anthropic's cost measurements as a direction and not a promise. They come from internal benchmarks. The numbers we report upward should be ones measured on our workload.

Marco